**`OTEL_EXPORTER_OTLP_ENDPOINT` in a Claude apps gateway managed policy**

`OTEL_EXPORTER_OTLP_ENDPOINT`, set in the `env` block of a managed policy (the gateway's settings per identity provider group), makes Claude Code sessions signed in through `/login` export telemetry directly to a collector rather than through the Claude apps gateway's relay. The value is the collector's `https://` base URL. Claude Code adds `/v1/metrics`, `/v1/logs`, or `/v1/traces` and sends each signal over OTLP/HTTP. Each developer's machine needs Claude Code v2.1.265 or later; older clients keep using the relay.

```yaml
env:
  OTEL_EXPORTER_OTLP_ENDPOINT: https://otel-collector.example.com:4318
```